**What "Deprecated" means in the MCP specification**

Deprecated is a state that a feature of the Model Context Protocol (MCP) specification can hold under the feature lifecycle and deprecation policy. A Deprecated feature remains part of the specification, but it is scheduled for removal. New implementations SHOULD NOT adopt it. Existing implementations SHOULD migrate away from it before its earliest removal, the point at which the feature becomes eligible to be taken out of the specification.